**Was "Block all desktop extensions" already chosen before a change?**

To learn whether an organization had the Claude Desktop option "Block all desktop extensions" selected before someone changed it, read the `previous_value` field of the settings update in the Compliance API activity feed. A true there says the block was selected beforehand. A false or a null says it was not, so null should not be treated as a third state. The entry sits in the `updates` array of a `ClaudeOrganizationSettingsUpdated` activity, with the type `claude_desktop_extensions_blocked` (`ClaudeDesktopExtensionsBlocked`).